Claude Cowork can run an intercompany reconciliation from this sample prompt, entered with the working folder set to the one holding both subledger exports, the foreign exchange (FX) rate sheet and the journal entry template:

```
Reconcile the March intercompany balances across both subledgers. Normalize FX to USD at the month-end rate, fuzzy-match by amount and reference, and sort the differences into timing, rounding, and true breaks. For every true break, draft the journal entry with Dr/Cr, memo, and support reference, and write the recon workbook to this folder.
```

Dr/Cr stands for debit and credit, and "recon" is short for reconciliation. The prompt works with or without the Finance plugin.